`service.name` is an OpenTelemetry attribute that Claude Code sessions report, and Claude Code 2.1.332 changed its default for sessions in the desktop Code tab. Those sessions now use `claude-code-desktop`. Any filter keyed on `claude-code` needs updating after this release. Anyone who prefers the old name can keep it by setting the `OTEL_SERVICE_NAME` environment variable:

```bash
OTEL_SERVICE_NAME=claude-code
```